Tomás maintains a desktop assistant that signs in to several Model Context Protocol (MCP) servers. He wants each token to work only at the server it was requested for, but the authorization server he tests against doesn't seem to restrict tokens that way, so he is tempted to skip naming the target server.

The feature he needs is RFC 8707 Resource Indicators, which bind a token to its intended audience, meaning the service it was issued for. That binding happens only when the authorization server supports the capability. Even so, the MCP authorization specification (version 2026-07-28) says MCP clients MUST include the `resource` parameter, so that both current and future adoption are possible.

Tomás sends `resource` in two places: in the authorization request and again in the token request. Sending it in only one of them does not meet the requirement.